**Troubleshooting: sandboxes stop starting after GKE upgraded ahead of the `v1beta1` move**

*Applies to:* self-hosted Claude Managed Agents on Google Kubernetes Engine (GKE), where the cluster reached 1.37.2-gke.1325000 before the move from the Agent Sandbox `v1alpha1` API to `v1beta1` was finished.

**Symptom.** No sandbox starts or resumes. The dispatcher, the component that gives each session its own sandbox pod, logs `failed to convert object version`.

**Cause.** At least one Agent Sandbox resource type still records `v1alpha1` as a stored version.

**Diagnosis.** List the API versions that the cluster serves:

```bash
kubectl api-versions | grep agents.x-k8s.io
```

If both versions appear, fix the stored versions as shown below. If only `v1beta1` appears, reinstall the sandbox chart for each environment that still uses `v1alpha1`, and update the owner references for the others.

**Before you fix it.** Changing the record could make every object of a type unreadable. Ask Google Cloud support first. The one exception is a cluster where the move's loop that stores every object as `v1beta1` already patched every object on 1.36.3-gke.1767000 or a later 1.36 version.

**Fix.** Record `v1beta1` as the only stored version for the four custom resource definitions:

```bash
kubectl patch crd sandboxes.agents.x-k8s.io --subresource=status \
  --type=merge -p '{"status":{"storedVersions":["v1beta1"]}}'
kubectl patch crd sandboxclaims.extensions.agents.x-k8s.io --subresource=status \
  --type=merge -p '{"status":{"storedVersions":["v1beta1"]}}'
kubectl patch crd sandboxtemplates.extensions.agents.x-k8s.io --subresource=status \
  --type=merge -p '{"status":{"storedVersions":["v1beta1"]}}'
kubectl patch crd sandboxwarmpools.extensions.agents.x-k8s.io --subresource=status \
  --type=merge -p '{"status":{"storedVersions":["v1beta1"]}}'
```

Repeat the `kubectl api-versions` command until it shows only `v1beta1`, and then follow the fix for that result.

**Verify.** Confirm that a new session and an older session can each run a command. If either can't, read `kubectl -n cma logs deployment/cma-dispatcher`. Leave any maintenance exclusion in place until both sessions work and `v1alpha1` is absent from both version checks.